The `tres-recon-gaps` skill in the TRES Finance plugin for Claude Code fixes the form of its primary output: Claude is told always to generate a standalone `.html` dashboard of the reconciliation gaps and not to fall back to an inline widget. For the full visual spec, covering fonts, colors, layout, column widths, modal behavior and the API call mechanism, Claude reads `references/html-template-notes.md`. After the file is generated, it is shown to the user with `present_files`.